Shift rotas for a restaurant come from a Ruby agent on the Anthropic SDK tool runner, configured with `output_config.format_` and `stop_sequences`. The developer plans to strip those settings by hand before asking for a summary, then restore them.

He doesn't have to. For on-demand compaction (beta `compact-2026-09-04`), calling `compact_before_next_turn` makes the runner build the summary request from its own parameters. It omits the output controls the API rejects on that request, which are `stop_sequences`, `output_config.format` (`output_config.format_` in Ruby) and a `tool_choice` of type `any` or `tool`, and it sends them again on later requests. If one still causes a 400 on the compaction request, upgrading to the latest SDK version is the fix.

The runner also leaves out `context_management`. It can't compact on demand while that field has a compaction edit, so each runner should use one kind of compaction.